**Admin here. I thought managed settings always had the last word on the model. Does our pinned `model` still apply when a host platform embeds Claude Code?**

Not when the host sets `CLAUDE_CODE_PROVIDER_MANAGED_BY_HOST`, the variable used by platforms that manage model provider routing for Claude Code. In that case Claude Code ignores model-selection keys in managed settings, such as `model`, `fallbackModel`, and `modelOverrides`, whichever managed source delivers them. It likewise ignores model-selection variables in a managed `env` block, such as `ANTHROPIC_MODEL` and the `ANTHROPIC_DEFAULT_*_MODEL` family. The purpose is to let the host's model configuration take precedence over an out-of-date managed model pin. One control survives: an `availableModels` allowlist in managed settings continues to apply, unless the host supplies an allowlist of its own.